Some organizations have a policy that data must remain inside their own cloud environment, and they can still use Claude. An in-tenancy deployment alters the location of the data and the party on the other side of the contract, though safety monitoring is not turned off merely by making that choice. Claude is available this way via Google Cloud Vertex AI and AWS Bedrock.